Kwame teaches a programming course and wrote a Python helper that lets an agent tidy up sample projects. He wants a marker for "how the files looked before the agent started." File checkpointing in the Python Claude Agent SDK supplies one: each prompt that starts a turn is a checkpoint, and its user message's UUID is the restore point. He sends the prompt with `await client.query(...)` inside the client's `async with` block, iterates `client.receive_response()`, and stores the first user message's UUID:

```python
options = ClaudeAgentOptions(
    enable_file_checkpointing=True,
    permission_mode="acceptEdits",
    extra_args={"replay-user-messages": None},
)
checkpoint_id = None

async with ClaudeSDKClient(options) as client:
    await client.query("Add doc comments to utils.py")
    async for message in client.receive_response():
        if isinstance(message, UserMessage) and message.uuid and not checkpoint_id:
            checkpoint_id = message.uuid
```

The `not checkpoint_id` test keeps later messages from overwriting the value. UUIDs reach the stream only with `replay-user-messages` set, and the checkpoint is tied to the session that created it.